An expired or invalid Zoom access token has two listed remedies in the OAuth token lifecycle guide of the partner-built Zoom plugin. If the app has a refresh token, the credential used to get new access tokens without user re-authorization, it should refresh. If it does not, it should re-authorize. The signal that the access token is in this state is the status code Zoom returns, which the guide's error table lists as 401, "Unauthorized".